`ant auth login` is one of two ways to authenticate the assistant-ui × Claude Managed Agents quickstart. It is run once, and the SDK and the `ant` CLI share the resulting login. The alternative is an API key supplied in two places: export `ANTHROPIC_API_KEY` in the shell, and also put it in `.env` for the app, creating that file first.

```bash
cp .env.example .env
```

The export is needed because `ant apply`, the provisioning command, does not read `.env`.